A client that holds a 5-minute prompt cache open through long pauses cannot assume that every `max_tokens: 0` refresh call is accepted. In Anthropic's Claude Fable 5.1 test with 45-minute pauses, the sessions behind the published keep-alive cost repeated a refused call within two seconds. Sessions that made only one attempt per call lost requests and did not count toward the figure. What removed those keep-alive requests was rate-limit refusal.